**Who decides what lands in the folder?**

A browser's download directory can be filled by the pages it visits, since a page can trigger a download. Treating that folder as the allowlisted place for uploads would make every such file uploadable, so the two locations must stay separate. Having no allowlist leaves everything readable by your executor open to being sent to a malicious page's own site. Both warnings apply to the optional `file_upload` member of Claude's browser use tool, `browser_toolset_20260801`.